Three configurations take a Claude Enterprise organization out of the automatic malicious-content check for uploaded skills and plugins: customer-managed encryption keys (CMEK), zero data retention (ZDR), and HIPAA configurations. An organization with any one of them goes on installing skills and plugins in its usual way, with no scan added. The feature that these organizations don't receive is skill and plugin scanning.